No cache reads and no continuable output means no token: a Claude request refused in that state leaves nothing to redeem on a fallback model. Meeting either requirement satisfies this condition of the beta feature, although the other conditions still apply. A request that missed the cache entirely but wrote part of an answer gets a token good for continuing that answer, with zero credit. The field that delivers it is `stop_details.fallback_credit_token`.